**Review Checklist: Comparing a Tool with the mcp-builder Sample**

This list checks a read-only MCP tool against `example_search_users`, the made-up example in the Node/TypeScript MCP Server Implementation Guide from the mcp-builder skill in Anthropic's anthropics/skills repository. The guide targets v1 of `@modelcontextprotocol/sdk` and should be used only where a project already depends on v1.

**Registration.** The call has three arguments, `server.registerTool(name, config, handler)`. Confirm that the config includes `title`, `description`, `inputSchema` and `annotations`, and that the handler is async.

**Schema.** The value of `inputSchema` should be the schema object built with Zod, the runtime validation library. In the sample, every field has a `.describe(...)` text and the object ends in `.strict()`, so extra fields are forbidden.

**String limits.** Look for length bounds with readable messages, as in the sample's query field:

```typescript
z.string()
  .min(2, "Query must be at least 2 characters")
  .max(200, "Query must not exceed 200 characters")
```

**Annotations.** The sample sets all four behavior hints for its search tool: `readOnlyHint: true`, `destructiveHint: false`, `idempotentHint: true` and `openWorldHint: true`.

**Optional data.** When API results are reshaped, missing values need handling. The sample adds a field only when it is present by using a conditional spread, and it fills in a default with `??`:

```typescript
...(user.team ? { team: user.team } : {}),
active: user.active ?? true
```

**Failures and empty results.** The sample's handler body is enclosed in try/catch. On an error it returns `handleApiError(error)`, a helper's output, as text content instead of throwing. A search with no hits gets a short text reply of the form "No users found matching '<query>'".